When a cash forecast meets a new data shape and the output format has to be modeled for it, the file Claude is told to open is `reference/examples/worked-example.md`. A different trigger applies to `reference/gotchas.md`: extreme variance, or a connector sending back data that was not expected. These loading rules belong to cash-flow-snapshot, the skill in Anthropic's Small Business plugin that builds 30/60/90-day cash flow forecasts.